A toy manufacturer keeps a weekly backup of the files behind its internal Claude plugins. This week the job found every plugin and every version, then saved no files at all.

The job's last step uses the Plugins API download endpoint for Claude Enterprise:

```
GET /v1/organizations/plugins/{plugin_id}/versions/{version}/content
```

Because the manufacturer uses a customer-managed encryption key, each version's files are encrypted with that key. While the key is unavailable, this archive download returns `400` with `cmek_key_disabled` or `cmek_key_network_blocked`, and it can also return `503`. List requests normally still succeed in that state, which explains why the earlier steps looked healthy even though the download is a `GET` request like them. The job should report the week's backup as incomplete and repeat the downloads once the key is restored.